Plant tasks such as preparing quotes for make-to-order jobs, diagnosing breakdowns, producing the morning numbers and writing up nonconformances and 8Ds are covered by a set of twelve skills that Anthropic publishes on GitHub. A plant considering them should know their stated status. The README labels the project a reference implementation offered AS IS with no warranty, closed to contributions, and neither actively maintained nor monitored. The plugin is called Claude for Manufacturing and lives in anthropics/claude-plugins-official.